# Questions and answers: outbound links in a Claude MCP App

These answers concern MCP Apps, apps embedded in Claude, that belong to a connector published in the Connectors Directory. Such a connector lists trusted destinations under **Allowed link URIs** so that `ui/open-link` requests can skip the **Open external link** modal.

**Can the app open an allowlisted page automatically after a countdown?**
Not without the modal. The bypass applies only when the request follows a real user gesture, such as a button click. Timer-driven or programmatic requests, and requests sent after the browser's activation window has expired, don't bypass it. The confirmation click then gives the browser the gesture it requires for a new tab.

**Can I allowlist `tel` or `sms`?**
No. A custom-scheme entry must be a scheme that your application registers and owns. Generic, browser-internal and platform-reserved schemes are rejected, among them `tel`, `sms`, `mailto`, `http`, `https`, `file`, `data`, `javascript`, `blob`, `intent`, `android-app`, browser-extension schemes, and Windows shell schemes like `search-ms` and `shell`.

**What does this list cover?**

```text
https://example.com
https://docs.example.com
example-app
```

After a gesture, `https://example.com/pricing` and `https://docs.example.com/getting-started?ref=claude` open at once, and so does `example-app://open/project/123` except in Claude Desktop. The modal remains for `https://blog.example.com` (an unlisted subdomain), `http://example.com` (not HTTPS) and `https://example.com.attacker.net` (another hostname).

**What helps users when the modal does show?**
Give enough context in the app's interface that the destination URL displayed in the modal is one they recognize.